Read-only mode gives Claude Tag no protection against removal of Claude's Slack app. The mode refuses a range of manual changes in claude.ai and Slack, including disconnecting a workspace in claude.ai, but it allows uninstalling the app. An uninstall can disconnect a Slack workspace and delete that workspace's data. The mode's rules go with the Claude Tag API, which is in beta and available to Claude Enterprise organizations only.